# The Verification Portal linking flow as a set of states

An end customer who opens an enrollment link from a Claude Platform product passes through a few states in Anthropic's Verification Portal (`portal.anthropic.com`). The goal is to link their user profile, which identifies their traffic on that product, to their own Anthropic organization.

**State 1: logged out.** Entry requires an Anthropic account. An existing Claude Console or claude.ai account serves, and a person with neither creates an account here. The portal maintains a login session of its own, apart from those two products. Members of more than one organization choose which to link.

**State 2: invitation shown.** Once the customer is logged in, the name of the platform's Anthropic organization and the user profile's ID become visible. A card titled **Link your partner profile** presents the platform, the profile ID, the customer's organization and the time the invitation expires. It has two exits:

- **Link profile** accepts the invitation.
- **Skip for now** continues into the portal with nothing linked.

**Blocked state A: wrong role.** A person who is neither admin nor owner of the selected organization gets **Admin access needed** and cannot link. Switching to an organization where they hold one of those roles clears the block. If they have none, an admin or owner of their Anthropic organization must open the link.

**Blocked state B: already linked elsewhere.** Each user profile links to one organization. When it's attached to another, the portal declines with **This partner profile is already linked to a different organization**. Leaving this state takes two actions in order: an admin or owner of the currently linked organization unlinks the profile under **Linked accounts**, and the platform then creates and sends a new link.